**Fixing where an agent's model requests are served**

Claude Managed Agents lets a developer decide which geography handles the model requests an agent makes. The choices are `"us"` and `"global"`, and the model must be one that supports geographic pinning. The chosen value is stored with the model ID, in the object form of `model`, under the key `inference_geo`:

```json
{
  "name": "Pinned agent",
  "model": {"id": "claude-opus-5-6", "inference_geo": "us"}
}
```